**Model list for server-side fallback**

Server-side fallback, the beta Claude Messages API feature that reruns a refused request on another model within the same call, supports ten models:

- Fable: `claude-fable-5-2`, `claude-fable-5-1`, `claude-fable-5`
- Mythos: `claude-mythos-5-2`, `claude-mythos-5-1`
- Opus: `claude-opus-5-6`, `claude-opus-5-5`, `claude-opus-5`
- Sonnet: `claude-sonnet-5-6`, `claude-sonnet-5-5`

Each request sends the `server-side-fallback-2026-07-01` beta. For a model that the feature isn't available on, client-side fallback is the alternative.